Adding Claude Science app work to Claude doesn't pick up later changes by itself. Anything done in the standalone Claude Science app after its projects were added isn't added automatically. To bring the newer work over, add the work again at claude.ai/move-claude-science. That option is closed for a project that has since been shared, upgraded, or archived in Claude.